Hana added Claude-written descriptions to the front of every chunk in her research-paper index, expecting better search. Her retrieval scores dropped below the plain version instead.

She is using Contextual Embeddings, where Claude's short explanation of a chunk's place in its document is prepended to the chunk before embedding. The Claude Cookbook contextual retrieval guide (September 13, 2024) warns about this symptom. Some embedding models have fixed input token limits. A chunk with added context is longer than the chunk alone, so worse performance may mean the contextualized chunks are being truncated.

Truncation is a possible cause rather than a certain one, so Hana should compare the token length of her combined context-plus-chunk text with her embedding model's input limit. If the text runs over, the guide's advice is to consider an embedding model with a larger context window.